The `ncr-writeup` skill in Anthropic's Claude for Manufacturing plugin covers two gaps in the history search for a nonconformance report (NCR). With no searchable quality library, Claude is told to write "no searchable history available" rather than nothing. When prior NCRs exist but have no CAPA (corrective action) records, both facts are reported: the field `prior_ncrs_found` counts the earlier NCRs, and the history line says that whether a fix held cannot be judged.